**Our project still depends on the Claude Code SDK packages. I assumed we'd have to work out the switch to the Claude Agent SDK on our own. True?**

No, there is a documented path. The Agent SDK pages in the Claude Code docs include a Migration guide written for exactly this move, from the Claude Code SDK packages to the Agent SDK. Read that guide before changing your code.

The Agent SDK is a library for Python and TypeScript that runs the Claude Code binary in a process you operate. It gives your application the same tools, agent loop, and context management that power Claude Code, along with capabilities such as permissions, sessions, and hooks.